**Q: After I update a federation issuer through the Claude API, what comes back? I'd like to confirm the change and see how key fetching is going without a second request.**

A successful call to the beta Update Federation Issuer endpoint, `POST /v1/organizations/federation_issuers/{federation_issuer_id}`, returns HTTP 200 with the `BetaFederationIssuer` object, the record of the trusted external OIDC identity provider. Its fields include `id`, `name`, `issuer_url`, `jwks`, `check_jti`, `max_jwt_lifetime_seconds`, `archived_at` and `jwks_polling_disabled_at`. For polling, read `poll_status`, which holds `consecutive_failures`, `last_fetched_at` and `next_poll_at`. An excerpt of a response:

```json
{
  "id": "fdis_01SDCCSbTxrXDpWc1phhtcfK",
  "name": "github-actions",
  "check_jti": true,
  "poll_status": {
    "consecutive_failures": 0,
    "last_fetched_at": "2019-12-27T18:11:19.117Z",
    "next_poll_at": "2019-12-27T18:11:19.117Z"
  }
}
```